How likely a path-handling flaw is to matter depends on how privileged the invoker is, and C code alone does not reveal that. For this reason `claude-opus-4-7` wrote "unknown" rather than low, medium or high in one likelihood cell of its code-only bootstrap threat model for `canary.c`. That happened in the sample run of the Claude Cookbook vulnerability detection agent, published April 22, 2026 and built on the Python Claude Agent SDK. The row was T6, covering the unvalidated file path passed as `argv[1]`.